**Getting the user's decision on the first clip**

Before a multi-segment talking-avatar video continues past its first clip, the user has to see that clip and decide. Claude posts Segment 1's video URL in the chat, taking it from the output of `--wait -o <seg1.mp4>`. The user may pick "Cancel the multi-segment plan", "Re-render Seg 1" (changing prompt, reference, duration or quoted speech), or "Looks right — render Segs 2..N", which is marked recommended when the clip is clean. Only that last answer unlocks audio extraction and the parallel fan-out. The quickdesign plugin's UGC video pipeline presents these choices through `AskUserQuestion`.